**I figured structured outputs on Claude Platform were fully Zero Data Retention, with nothing kept at all. Right? And is `strict: true` treated differently?**

Not quite: the Zero Data Retention (ZDR) eligibility of structured outputs is qualified, and restrictions apply to Covered Models. Your prompts and Claude's outputs are not stored. The one item that is cached is the JSON schema, which is kept for up to 24 hours since its last use.

Strict tool use (`strict: true` on tools, which guarantees schema validation on tool names and inputs) is not treated differently. It runs through the same grammar pipeline as JSON outputs (`output_config.format`), so the same qualified ZDR terms cover it.